An operations engineer at a university pulls the Claude Tag configuration for the library's Slack workspace and sees null for a setting. He worries that the value was erased by mistake.

That null is expected behavior of Get Slack Workspace, the beta Claude API endpoint at `GET /v1/organizations/claude_tag/slack_workspaces/{id}`. The endpoint has an optional boolean query parameter, `include_inherited`. When it is `false` or omitted, as in his request, the `settings` object holds only what the workspace itself stores. A null there means the setting is not set on the workspace and is inherited instead.

This default view is the right one for his next job, which is listing the values the library's workspace sets on its own. To see the value that applies after the organization's Slack defaults are counted, he would repeat the call with `include_inherited=true`.